Residents of a mid-sized city report potholes, broken streetlights and missed trash pickups through a phone app. The developer wants every report sent to the right department within moments, with the street address pulled out as its own field, and a storm can multiply the day's traffic.

Claude Haiku 5.5 on Claude Platform is built for this profile: high-volume, latency-sensitive work. Its intended jobs include classification, routing, extraction and subagent tasks. Choosing a department is routing, and lifting out the address is extraction.

Some reports are muddled, such as one complaint that covers both a flooded drain and a fallen sign. Claude Haiku 5.5 supports adaptive thinking, in which the model determines when and how much to think. The developer can optionally set the `effort` parameter to trade response quality against speed and cost.